The `status` field of a Claude Managed Agents (beta) session aggregates the activity of all its agents. One thread in the `running` state is enough to make the whole session `running`. A workflow run that is still running can also hold the session at `running`, even while none of the run's threads is working. The value is `idle` when no thread is working and a thread waits on your client.